A risk officer at a regional lender already uses Claude during the working day and wants to know whether structured credit research can be brought into those conversations, rather than kept in a separate browser tab. The place to look is the Claude marketplace on claude.com, where partners list tools that can be attached to Claude.

One of those listings is Morningstar Credit Analytics. Its short description reads "structured credit insights and analytics," which matches what the officer is after. The listing page carries an "Add to Claude" button that opens in a new tab, and that button is the route for adding it. The page sits at claude.com/marketplace/plugins/morningstar-credit-analytics, alongside Morningstar's longer description and the names of the tools that the listing provides.